Before a formula is applied broadly, it should be tried on 2-3 cells, its referenced cells confirmed to exist, and its behavior tested with zero, negative and very large values. Several known traps deserve attention too: nulls that `pd.notna()` can catch, fiscal-year data that often sits far right in columns 50+, searches that stop at the first match, denominators left unchecked before a `/`, and links between sheets that miss the `Sheet1!A1` format. This testing strategy and these pitfalls come from the formula verification checklist of the xlsx skill in the excel-demo of anthropics/claude-agent-sdk-demos.